Scott Dietzen, co-founder at Augment Code, commented on Claude Sonnet in Anthropic's case study about Augment's use of Claude on Google Cloud. "Sonnet has abilities beyond other code models," he said. Dietzen also described how quickly the company moved: "We switched our production site to Claude in a weekend based on the quality." Augment builds AI-powered software development tools.